A Managed Agents self-hosted sandbox runs the agent's tools on your side, so the OpenTelemetry spans for those tools come from the Anthropic SDK and not from the Claude API. The environment worker in the Python, TypeScript, and Go SDKs emits them. To receive them, set up SDK tracing in the process that runs the worker: install the SDK, register a tracer provider, point an exporter at your platform, and configure the SDK. Then allow network traffic from the sandbox to your observability platform or OpenTelemetry Collector.